A restarted tool runner whose history is rejected

A developer saves every assistant message while streaming the beta tool runner in the Claude API's Python SDK, then starts a new runner from that list after a failure. If the list holds continued tool-use turns without their results, the API refuses it. Each assistant turn that stopped with `tool_use` and continued needs its partner recorded after it. That partner is the `tool_result` user turn, which the runner supplies through `runner.generate_tool_call_response()`.